# What Claude Science is and how it fits inside Claude

Claude Science is a set of additions to Claude for analyzing data. It once shipped as a standalone desktop app, but that app has closed. Claude Science is now turned on inside Claude itself, and people who used the old app can bring their work over at claude.ai/move-claude-science.

## Two additions: plugins and viewers

Turning on Claude Science gives Claude plugins and interactive viewers. The work takes place in a chat. Claude writes code to analyze a person's data and runs it, and the person then explores the results in the viewers.

A plugin is a package. It bundles skills, connectors, and commands so that all of them are added to Claude as a single unit. Who makes the choice depends on the plan:

- **Pro, Max, or Ultra**: the individual user picks which sets of Claude Science plugins to add.
- **Team and Enterprise**: an Owner turns on Claude Science.

A researcher on a Max plan therefore selects plugin sets alone, while a colleague whose account belongs to a Team organization depends on an Owner having turned Claude Science on.

## Where the code runs

The default location for running code in Claude Science is the cloud. The alternative is the user's own compute, a term that covers the user's computer as well as a server, lab machine, or cluster that the user connects. Someone who makes no such choice has their analysis code executed in the cloud.